**What exactly is a "work item" in a Claude self-hosted environment, and what causes one to show up?**

A work item is a unit of work in a self-hosted environment. The Claude API (beta) represents it as a `BetaSelfHostedWork` object. Two events put one in the queue: a session is created, or a long-dormant session receives new messages. New sessions are therefore not the only source of work. The environment worker polls for these queued items and executes them in a self-hosted sandbox. A pre-built version of that worker comes with the SDKs and CLI, and it calls the work endpoints automatically.